**Briefing: live feeds and housekeeping in the VideoDB connector for Claude**

**Live video.** Besides existing videos, the VideoDB connector for Claude monitors and searches live video. It connects RTSP feeds, the kind of live stream named in its marketplace listing, for continuous analysis and indexing. Recorded moments can be searched, and event alerts are sent to a webhook, a receiving address that the user configures.

**Tools for streams and events.** The connector's tool list includes `connect_rtstream`, `create_rtstream_index`, `create_rtstream_alert`, `create_event` and `export_rtstream_recording`. Four of the five carry "rtstream" in their names.

**Tools for collections and indexes.** Listed alongside them are `create_collection`, `create_index` and `aggregate_index`.

**Tools for deletion.** The connector can remove items as well as create them. Seven listed tools begin with "delete": `delete_video`, `delete_audio`, `delete_image`, `delete_collection`, `delete_index`, `delete_scene_index` and `delete_understanding`. Two of these pair by name with creation tools, since `delete_collection` matches `create_collection` and `delete_index` matches `create_index`.

**Access and cost.** A user signs in to VideoDB through the browser, so the chat with Claude requires no API key. The listing states that processing uses the user's VideoDB credits.